Miro's Canvas events gave Nicole Judson, the company's Influencer Marketing Manager, a before-and-after comparison for Claude Cowork. She reported to Anthropic that at the Canvas 2025 event, 64% of influencer content was live within 48 hours. Across the three Canvas 2026 events, after implementing Cowork, the average was 99%. Judson said Cowork was central to making review fast enough to hit that window.